Work that depends on today's date needs the date handed to the agents doing it, and an agent without `bash` still has a way to arrange that. At present a dynamic workflow in Claude Managed Agents (beta) can read the clock itself; the time is UTC, and the behavior isn't guaranteed by the API. A run's agents otherwise lack the date and time, so add "Take the current time inside the workflow and give the date and time to every agent." to the system prompt.